A chief of staff at an engineering consultancy has asked Claude how adoption looks across the company, and the answer raises a narrower question. She does not want to restate everything she already asked. She is working in Analytics Chat, the Claude Enterprise feature that answers plain-language questions about an organization's usage, and there she has no need to begin again. Follow-up questions in Analytics Chat keep the context of the conversation, so a user can drill into the data without starting over. After her broad question about adoption, she types a follow-up asking which groups are most active. Claude still has the earlier exchange as context and responds in the feature's format: a chart, table or stat card plus a short written summary.